**Q: I manage our privacy program but I'm not a lawyer, though we have in-house counsel I can go to. When the privacy-legal plugin asks who's using it, what are the choices, and where do I land?**

You would pick option 2. The `cold-start-interview` skill of the privacy-legal plugin, in Anthropic's claude-for-legal repository, asks who will use the plugin day to day and offers three answers. Option 1 is a lawyer or legal professional: an attorney, a paralegal, or privacy ops working under attorney oversight. Option 2 is a non-lawyer with attorney access: a non-lawyer in the DPO (data protection officer) office, a privacy program manager, or a founder handling privacy with an in-house or outside attorney to consult. Option 3 is a non-lawyer without regular attorney access, who is handling the work alone.